**Dates that make no sense in a usage report**

Mei, a platform administrator, is scripting a report of when each agent conversation started, when it last changed, and how much space it takes. Her date conversion produces impossible years, and her size total crashes on some entries.

Both problems come from how the Python Agent SDK fills `SDKSessionInfo`, the metadata object that `list_sessions()` returns for each past session. `last_modified` and `created_at` are times in milliseconds since epoch, so she must divide by 1000 before calling a function that expects seconds. `created_at` can also be `None`. `file_size` is the session file size in bytes, and it is `None` for remote storage backends, so a sum has to skip those entries.

```python
from datetime import datetime
from claude_agent_sdk import list_sessions

sessions = list_sessions()
for s in sessions:
    print(s.summary, datetime.fromtimestamp(s.last_modified / 1000))

total_bytes = sum(s.file_size for s in sessions if s.file_size is not None)
```